**Q: Hevy plugin for Claude: which get and search tools?**

The plugin for Hevy, the gym workout tracking app, lists five tools whose names begin with `get_` or `search_`:

- `get_user_preferences`
- `get_user_workouts`
- `get_user_routines`
- `get_hevy_routine_folders`
- `search_hevy_exercises`

Four of them are `get_` tools, named for preferences, workouts, routines and routine folders. The fifth, `search_hevy_exercises`, is the only search tool on the list. Together they make up five of the 13 tools shown on Hevy's page in the Claude marketplace, and the remaining eight have names that begin with `create_`, `update_` or `render_`.